A consultancy's infrastructure manager wants staff to use Claude in Word and PowerPoint without individual Claude accounts, with all requests passing through one service that his team runs. He has heard of LiteLLM and asks whether it is an Anthropic product.

It is not. LiteLLM is a third-party proxy service that can serve as the LLM gateway for the Claude for M365 Office add-ins. On the LLM gateway connection path, add-in requests route through the gateway to the chosen provider, and users need a gateway URL and API token from IT. Anthropic publishes example LiteLLM configurations that route to Anthropic, Amazon Bedrock, Vertex AI, or Azure.

Anthropic does not endorse, maintain, or audit LiteLLM's security or functionality. The examples are informational, may become outdated, and are used at his own discretion. He must also avoid PyPI versions 1.82.7, 1.82.8, and 1.107.0, which contained credential-stealing malware.